The "Fast Decision Tree" in the Video SDK Linux 5-Minute Preflight Runbook (Zoom plugin, Anthropic's knowledge-work-plugins repository) maps three symptoms in a Zoom Video SDK Linux app to likely causes:

- Join fails immediately: an invalid or expired token, or a session field mismatch.
- Media state stuck: a listener binding/order issue, or a permission/device problem.
- Inconsistent behavior after an update: a wrapper/native SDK version mismatch.